**When does VS Code show `Could not locate the Claude CLI on PATH`, and will it start Claude Code anyway?**

It won't. The Claude Code VS Code extension refuses to launch Claude Code until it finds the installed `claude` on PATH. The error appears on Windows when three conditions hold together: you open Claude Code in the integrated terminal, that terminal's shell is PowerShell, and the extension can't find the installed `claude` executable on PATH. The full message reads:

```text
Could not locate the Claude CLI on PATH. You can install it or add it to your system PATH (not only your PowerShell profile), then restart your editor.
```